**My Claude Code plugin command loops over a list of items and makes an MCP call for each one. Sometimes a couple fail while the rest go through. How should I report that?**

Track successes and failures separately, then report a summary. The tool-usage guide in the mcp-integration skill of Anthropic's plugin-dev toolkit calls this case partial success: a batch operation with multiple MCP (Model Context Protocol) calls in which only some succeed. The summary it recommends states how many items were processed, lists the failed items with the reason, and suggests a retry or manual intervention.

```markdown
Steps:
1. Batch operation with multiple MCP calls
2. Track successes and failures separately
3. Report summary:
   - "Successfully processed 8 of 10 items"
   - "Failed items: [item1, item2] due to [reason]"
   - Suggest retry or manual intervention
```